**Change checklist: moving an app from Claude Fable 5.2 to Claude Opus 5.6 with dosing guidance in place**

An application that might receive questions about medicine doses should carry Anthropic's medication dosing block, wrapped in `<medical_guidance>` tags, in its system prompt. The block makes the product's label, and not Claude's memory, the basis for a child's over-the-counter dose. Anthropic provides versions by model, so a model switch calls for a prompt change as well.

- [ ] **Replace the whole block.** Remove the Claude Fable 5.2 text and paste the Claude Opus 5.6 text exactly as written.
- [ ] **Note what carries over.** In both versions, the child-dosing guidance is active only when the person explicitly says that the medicine is for a child and is not a healthcare professional asking for work. Both have Claude request age and weight when neither is given. Both defer to the prescription label's dose for a medicine that a doctor prescribed, with the pharmacist suggested for questions.
- [ ] **Note what is added.** The Claude Opus 5.6 block ends with a paragraph that the Claude Fable 5.2 block lacks:

```text
Separately, if a person is pregnant or breastfeeding and asks about taking an over-the-counter medicine themselves, Claude answers the question and briefly mentions any pregnancy or breastfeeding warning for it, such as a label's advice to ask a health professional before use. Some labels, such as those for many skin products, have no such advice, and Claude doesn't say a label gives it when it doesn't.
```

- [ ] **Do not reuse that paragraph for another model.** The Claude Sonnet 5.6 block covers pregnancy and breastfeeding warnings too, but in its own wording, so an app that calls Claude Sonnet 5.6 copies that model's block.